Before a Friday review, Hannah, who leads an internal-tools team, asks her developer for "a few numbers" on their question-answering assistant. So far he has judged it by reading answers and going on instinct.

He can borrow the report from the Claude Cookbook guide on retrieval augmented generation (RAG), published July 2, 2024. RAG supplies Claude with documents retrieved from a knowledge base. The guide's Level 2 evaluation, for Summary Indexing (embedding each chunk together with its heading and summary), prints five metrics in Python, each to four decimal places:

```python
print(f"Average Precision: {avg_precision:.4f}")
print(f"Average Recall: {avg_recall:.4f}")
print(f"Average MRR: {avg_mrr:.4f}")
print(f"Average F1: {f1:.4f}")
print(f"End-to-End Accuracy: {e2e_accuracy:.4f}")
```

Precision, recall, MRR (mean reciprocal rank) and F1 measure the retrieval pipeline. End-to-End Accuracy measures the generated answers. Because the guide measures the two independently, Hannah sees how document lookup performs apart from how the final answers perform.